For `server_timeout_minutes`, the range to use with Resumable Messages (beta) on Claude Models on Google Cloud (Anthropic managed) runs from a low of 15 to a high of 29. The field sets the server timeout, meaning how long the API works on one request, and in general it accepts integers up to 60. The tighter ceiling exists because a request on this platform can end after 30 minutes with no resumption token. This fragment shows the largest value to use there:

```json
{
  "server_timeout_minutes": 29
}
```